Beta is the stage in which a Model Context Protocol (MCP) extension gathers evidence: it keeps a public list of known implementations along with the feedback received from them. Two exits lead out of Beta. A second Extensions Track SEP (a formal proposal, following the one that brought the extension to Beta) moves it to Stable, and it requires a conformance scenario plus two independent implementations that interoperate, one client-side and one server-side. The alternative is a Standards Track SEP, which promotes the extension into the core specification.